**The `Lost connection to Claude Code on <host>` card in Claude Desktop**

`Lost connection to Claude Code on <host>` is an error card in a Claude Desktop SSH session. It means that Desktop can't tell whether Claude Code's work on the remote machine is still in progress. Selecting **Continue here anyway** can make Claude Code repeat that work, so if the work must not run twice, first check on the remote machine whether it has finished. Don't run `claude --resume` for the conversation on that machine, because the conversation's Claude Code process may still be running.